A developer maintaining an English-language email-drafting tool inherits a helper that divides a message's character count by 3.5 to guess its size for Claude. No comment explains the number, and he wants to know whether it is safe to keep.

The figure is the approximate number of English characters in a token, the smallest unit of a language model, on earlier Claude models. On those models, a 700-character English email is roughly 200 tokens. The estimate belongs to models that predate the newer tokenizer. Claude 4.7 and later models and Claude Mythos Preview use that newer tokenizer, which produces approximately 30 percent more tokens for the same text, so the helper would tend to undercount there. The ratio also describes English only. For exact values, he should use token counting with the model the tool runs on.